**A colleague told me that anything built on Claude Managed Agents falls under zero data retention. Can someone confirm?**

That's mistaken. Claude Managed Agents, currently in beta, is not eligible for zero data retention (ZDR), and that includes its agent toolset of built-in tools like `bash`, `read` and `write`. One exception exists: self-hosted Managed Agents under Legacy ZDR. Both parts of that condition matter, since the exception names self-hosted deployments and Legacy ZDR together. Outside it, treat Managed Agents as ineligible. Relevant here is that sessions are stateful resources, and their transcripts stay stored until you delete them.